**Telling apart 403 responses when archiving a service account**

HTTP status 403 alone does not say which error code a Claude API request to archive a service account ran into. The field to read in the response body is `error.details.error_code`, where the value can be `api_key_requester_unconfirmed` or `sandbox_egress_restricted`. Error handling should also allow for the general HTTP errors that every method can produce. These two 403 codes are the ones listed for the Archive Service Account endpoint.